**Writing a procedure into a Claude prompt**

*Claude needs to do four things to each bug report, in sequence, none skipped. Best way to write that?*

Lay the instructions out as sequential steps in a numbered list or bullet points. That is the recommended format whenever the order of the steps matters or when all of them must be completed, and your case meets both conditions. For example:

```text
For each bug report:
1. Summarize the problem in one sentence.
2. List the steps to reproduce it.
3. Assign a severity of low, medium or high.
4. Draft a reply to the reporter.
```

This is a general technique for current Claude models, including Claude 4.6 and later models and Claude Haiku 4.5.